**Q: I put "never run this command" in my CLAUDE.md, so Claude Code is blocked from running it now, correct?**

A: No. `CLAUDE.md` and permissions solve different problems. `CLAUDE.md` tells Claude how your project works so that it makes good decisions. It suits the guidance you'd give a new teammate, such as project conventions, build commands and where files belong. To block an action in Claude Code, use permissions or hooks.

Keep one warning in mind when you write permission rules for shell commands. A Bash or PowerShell permission rule can miss the same command written another way, so such a rule isn't a security boundary. You can review the resolved allow and deny rules currently in effect with `/permissions`.